**I think the Anthropic directory made a mistake turning down my plugin. Where do I argue my case?**

File an appeal inside the developer portal at claude.ai/directory/manage. The same process covers a refusal (one version stopped) and a rejection (the whole submission stopped):

1. Open the plugin from **Submissions**.
2. Select **Appeal this decision**.
3. Say why the decision should change.
4. Write your statement.
5. Select **Send appeal**.

Watch the appeal's case page afterward, because that's where replies appear. Each decision can be appealed just once, by a member who can edit the plugin. If the decision was a rejection, send the appeal before editing or resubmitting the plugin.